A project often has several pieces that a person returns to at different times. Resuming each piece at the point where it was set down, and developing fresh ideas into a result worth sharing with others, is a way of working that Claude supports. Claude is the AI assistant from Anthropic that people collaborate with by chatting.